Before launching an inventory-auditing agent, a developer wants to try several trimming thresholds on saved conversations. His current method generates a full reply for each setting just to see how large the prompt ended up.

The Claude API's token counting endpoint gives that preview directly, because it supports context management. Context editing is the beta feature that clears selected history, such as old tool results, before the prompt reaches Claude. In the Python SDK, he calls `client.beta.messages.count_tokens(...)` with the beta header and the edits under test:

```python
client = anthropic.Anthropic()

response = client.beta.messages.count_tokens(
    model="claude-opus-5-6",
    messages=[{"role": "user", "content": "Continue our conversation..."}],
    betas=["context-management-2025-06-27"],
    context_management={
        "edits": [
            {
                "type": "clear_tool_uses_20250919",
                "trigger": {"type": "input_tokens", "value": 30000},
                "keep": {"type": "tool_uses", "value": 5},
            }
        ]
    },
)
print(response.input_tokens)
```

He substitutes a saved conversation for `messages`, varies `trigger` and `keep`, and reads `input_tokens`, the prompt's size after the edits are applied.